Devon, a QA engineer, ran the tests on his reworked inventory agent several times during the StockPilot workshop. He cannot remember his last result, and his submission needs that number.

The submit-solution skill in the GitHub repository anthropics/cwc-workshops has Claude fetch the final eval score, meaning the result of the workshop's evaluation tasks, with one command:

```bash
ls -t evals/reports/*/starter.json | head -1 | xargs cat | python -c "import json,sys; d=json.load(sys.stdin); print(f'{d[\"score\"]:.0%}')"
```

Here `ls -t` with `head -1` picks the most recent `evals/reports/*/starter.json` file. The Python one-liner loads that JSON and prints its `score` field as a percentage. The figure goes into Devon's commit message and into the "Final eval score" line of his pull request body. The `evals/reports/` folder itself stays out of the commit.